**What is Claude Desktop on 3P? Is it a separate app that we have to get somewhere else?**

It's the same app. Claude Desktop on third-party (3P) is the standard Claude Desktop application with a managed configuration added, and that configuration is what switches on third-party inference mode. A rollout has four stages: you check that your devices can run it, decide how the configuration will reach them, install the app, and then verify the deployment. If you want to see it working before you commit to a full rollout, set it up on a single machine first.